**Our engineers use Claude Code all day. That's separate from the API numbers in Usage and Cost Analytics, right?**

No. An organization's figures in the Usage and Cost Analytics API include Claude Code and Console use. To narrow a read, add `products[]` with `messages_api`, `message_batches_api` or `managed_agents_api`, and apply it to both the `/usage` and `/cost` endpoints:

```
GET /v1/organizations/analytics/usage?products[]=messages_api&products[]=message_batches_api
GET /v1/organizations/analytics/cost?products[]=messages_api&products[]=message_batches_api
```

The filter can remove more than you intend. It keeps only rows attributed to the products you list, so rows with no product disappear, as does traffic attributed to some other product. Run the same range once without the filter and compare the two totals to see how much was left out.